A platform engineer named Tomás has just typed a schedule for an automated bug report and doesn't trust that he put the fields in the right order. He also wonders how exact the start time will be and how many of these jobs his company can have.

He is using the Sentry triage quickstart in `anthropics/claude-quickstarts`, which runs a Claude Managed Agent through a deployment: an agent, environment, vault and first message bundled with a cron schedule. After `deployments.create`, the response contains `schedule.upcoming_runs_at`, which confirms when the expression will fire. The quickstart's script prints it:

```bash
uv run python deploy.py
```

According to the quickstart's `skill.md`, runs may start up to 10 seconds late, granularity is per-minute, and an organization can have up to 1,000 deployments. Tomás compares the printed upcoming runs with the times he intended.